When Anthropic added keys to the Claude Console that act as a user (personal keys) or as a service account (service account keys), it did not drop support for the type that was already available. That type continues to be supported, with the status of a legacy option. Its name is the workspace API key.